While debugging a long automated browsing run, a support engineer finds a page load in the log that he did not expect. He wants to know who asked for it: the model itself, or something acting for the model. The Claude Messages API answers this inside each browser tool use block, the object of type `"tool_use"` that records one call to a browser action. Its `caller` field, of type `ToolUseCaller`, identifies which party invoked the tool call. There are two possibilities: the model directly, or a server tool on its behalf.

The field appears in blocks across the browser toolset, including `BrowserNavigateToolUseBlock`, `BrowserNewTabToolUseBlock` and `BrowserReadConsoleToolUseBlock`. He finds the block whose `name` is `"navigate"` and reads its `caller`. From then on he logs `caller` next to `id` and `name` for every browser action.